# Memo to a lab group: trying a Claude Academy course

**Subject: AI Fluency for Scientists (beta)**

I suggest we each work through AI Fluency for Scientists, a beta course on Claude Academy, and compare notes. Here is what to expect.

**It fits into small gaps.** Every lesson takes 2 to 7 minutes. Most are hands-on exercises in Claude, so plan to be at a keyboard.

**Do the planning part before handing over any work.** "Lay the groundwork" recommends that you first develop a plan for how you will collaborate with an AI. It also has you set rules for which data you feel comfortable sharing with it. Please bring your plan and your rules when we meet.

**The habits carry over to other tools.** "Build good habits for working with AI" gives you seven habits, and they hold for any task and any AI tool. They are intended to get better results while keeping you in control, so the thinking and the decisions stay yours.

**You will each end up with three things:**

1. A workspace where Claude already knows your research, which spares you from explaining it each time.
2. An agent that looks for new papers in your field and sends you a report every week.
3. A five-task benchmark, which shows whether a new model is better at your own work.

When we compare notes, I would like to hear which five tasks each of you put in the benchmark and which of the seven habits changed how you work.